**I assumed that updating a Workload Identity Federation service account or issuer in the Claude Admin API means sending PATCH or PUT. Which verb is it really?**

Updates use `POST`, sent to the path of the individual resource, and reads use `GET` on that same path. For a single service account, the non-human identity that a federated token acts as, the path is `/v1/organizations/service_accounts/{service_account_id}`. For a single federation issuer, the record of an OIDC identity provider, it is `/v1/organizations/federation_issuers/{issuer_id}`.

Both live on `https://api.anthropic.com`, and both need the API version header plus an OAuth bearer token with the `org:admin` scope. Issuer updates have a limit: an OAuth caller can't update an issuer that backs a rule whose `oauth_scope` is something other than `workspace:developer` or `workspace:inference`.